A nonprofit's communications lead has twelve things she wants to say about a new volunteer program and no idea which should lead, or how to back any of them up.

Anthropic's marketing plugin includes a campaign-plan skill (command `/campaign-plan`) that splits campaign messaging into four parts. The core message is one sentence capturing what the audience should think, feel or do. Supporting messages are 3-4 points that provide evidence, address objections or elaborate on benefits. Proof points are data, case studies, testimonials or third-party validation, supplied for each supporting message. Differentiation states what makes the offering different from alternatives, and the skill counts doing nothing as one of those alternatives.

Applied to her list, the structure means choosing one sentence to lead, keeping three or four supporting points with proof attached to each, and explaining why volunteering beats staying home.